After marking a long style guide for reuse, the developer of a Go copy-editing tool for a magazine can't tell whether anything changed. She has been timing requests with a stopwatch function and guessing from the noisy results.

The Claude API reports prompt caching activity on the response, so there is a direct check. In the Anthropic Go SDK, two fields of `resp.Usage` verify cache hits: `CacheCreationInputTokens` counts input tokens written to the cache, and `CacheReadInputTokens` counts input tokens read from it.

```go
resp, err := client.Messages.New(context.Background(), params)
if err != nil {
    log.Fatal(err)
}
fmt.Println("created:", resp.Usage.CacheCreationInputTokens)
fmt.Println("read:", resp.Usage.CacheReadInputTokens)
```

Printing both numbers for two consecutive requests that share the style guide shows whether the second one read from the cache.